An HR business partner is helping company counsel with an investigation and sees a line in capital letters on the draft memo. He asks whether someone typed it by hand and whether it will appear on the next revision too.

The label comes from the tool's instructions. The investigation-memo skill in the `employment-legal` plugin, published in Anthropic's claude-for-legal GitHub repository, instructs that all of its output be marked:

```
PRIVILEGED AND CONFIDENTIAL — ATTORNEY WORK PRODUCT
```

Since the instruction covers all output, it applies to a first draft produced by `/employment-legal:investigation-memo [matter name]` and equally to an update of an existing memo. The plugin's README gives the general approach behind such labels: "Privilege markers are applied conservatively so nothing waives by accident." The marked memo remains a draft for attorney review.